**The timeout error result and the steps before it**

The timeout error result is the `tool_result` an application returns when a command from the Claude API bash tool (`bash_20250124`) passes its deadline. Two actions come first: the application stops the shell along with everything the command started, and then it restarts the session. The result carries a message about the deadline and sets `is_error` to `true`, marking the call as failed.

```json
{
  "type": "tool_result",
  "tool_use_id": "toolu_01A09q90qw90lq917835lq9",
  "content": "Error: command did not finish within 30 seconds",
  "is_error": true
}
```